A print shop chain's developer wrote a Claude checker that cares only about uploaded artwork. Anything that isn't a file gets a 404. After a brief outage, checking never resumed, though the service was running fine.

The 404 was the obstacle. When the Inference hooks circuit breaker (Claude Enterprise only) has tripped and halted enforcement, Anthropic probes the AI security server with a prompt, not a file. It is the synthetic prompt that **Test connection** sends: `source.application` is `config-test`, it is signed like every other request, and it carries no user content. A server that handles only files has to answer it too.

The fix is to verify the signature as usual and reply with HTTP 200 and a valid verdict such as `{"action": "allow"}`. The team can confirm the change with **Test connection**, whose test prompt doesn't count toward the circuit breaker.